**When Claude only hears "Task failed"**

A warehouse team's inventory sync breaks overnight, and all Claude can relay is `Task failed`. Rafael, who wrote the integration, wants Claude to know that a supplier feed was empty.

His Model Context Protocol (MCP) server runs the sync as a task and reports its state in `tasks/get` responses. For status `failed`, the tasks extension requires a top-level `error` object shaped `{ code, message, data }`, and Claude Code tells Claude its `message`. Without that `message`, Claude gets the `statusMessage`, and without either it gets `Task failed`. Rafael should put the empty-feed explanation in the error's `message`.

A stopped job follows a shorter chain. For status `cancelled`, Claude Code tells Claude the `statusMessage`, or else `Task was cancelled by the server`. If his server cancels a sync for maintenance, `statusMessage` is where the reason belongs.